JSON and freeform notes divide the work of recording a Claude agent's state according to what is being recorded. JSON, or any other structured format, is for structured information such as test results or task status, because it makes schema requirements explicit to Claude. Unstructured text works well for general progress and context. In a typical setup, per-test status goes in a file like `tests.json`, and a running account of the session goes in a file like `progress.txt`.